**Where a code change requested in Slack ends up**

After asking @Claude in a Slack channel to change some code, look in the same thread for a link. It usually points to a pull request on GitHub, and that pull request is in draft state. Its author is not the person who typed the request, because Claude Tag opens it under the Claude GitHub App. A draft pull request is the usual outcome of Claude Tag code work rather than a guaranteed one.